Proof that a given Access Transparency event is part of your organization's transparency log (beta) starts with a number on the event. The Activity Feed serves it as `transparency_log_leaf_index`. Send that number, an integer of zero or more, as `leaf_index`; a missing or malformed value draws a `400`. The string `organization_id` may be added but is optional. The Merkle inclusion proof comes back from the Compliance API route `GET /v1/compliance/transparency_log/inclusion`.